Handling a Claude Managed Agents webhook (beta) takes two steps: read the event's `type` and `id`, then fetch the object with a `GET` call. The delivery does not contain the full object, which keeps it small and prevents a retried delivery from carrying stale data. Deletion events such as `session.deleted`, `agent.deleted` and `deployment.deleted` skip the second step, because the object no longer exists and the event should be treated as final.